**Avoiding duplicate classifier runs when rules disagree**

Suppose one Claude Approvals rule reads `repo/change_risk(rigor=quick)` and another reads `repo/change_risk(rigor=thorough)` on the same pull request. Unless the input says how to combine them, each value gets its own billed run. The key that collapses them into one run is `merge`, set on the input in the classifier's `def.yml`. In the definition below, `right` picks `thorough`, the later word in `values`, and `left` would pick the earlier one. For numbers, `min` takes the smaller and `max` the larger, while `list` passes every requested word. Team and Enterprise organizations have Claude Approvals as a public beta.

```yaml
inputs:
  rigor: { values: [quick, thorough], merge: right, default: quick }
```